**Join first, connect audio afterwards**

Audio should be connected after a session is joined rather than during the join, and the `video-sdk/windows` skill in the partner-built Zoom plugin flags the setting `audioOption.connect = false` as important for the Zoom Video SDK for Windows. Its example additionally joins with `videoOption.localVideoOn = false` and `audioOption.mute = true`. These options travel with the session name, user name and JWT token in a `ZoomVideoSDKSessionContext`.

```cpp
ZoomVideoSDKSessionContext session_context;
session_context.sessionName = L"my-session";
session_context.userName = L"Windows User";
session_context.token = L"your-jwt-token";
session_context.videoOption.localVideoOn = false;
session_context.audioOption.connect = false;
session_context.audioOption.mute = true;

IZoomVideoSDKSession* session = video_sdk_obj->joinSession(session_context);
```